**Starting from a session ID**

With nothing but a session ID copied from an application log, a Developer or Admin can search for that Claude Managed Agents session in the Console and read its name, status, agent, input and output tokens, and cost. Without an ID, filtering by status or by created shortens the candidates. These controls belong to the session list of the Console session viewer, which other roles cannot access.